**Which model does our inference credential need access to for risk detection? Checks keep failing on self-hosted Claude Managed Agents, and I can't tell what the provider is objecting to.**

The server's inference credential must be able to call `claude-haiku-5-5`, and you must also have met your inference provider's requirements. Verify both.

To see what the provider said, search the server log for `call failed`. The `status` value on those lines is your inference provider's answer. On Kubernetes, read the log with:

```bash
kubectl -n cma-server logs -l anthropic.com/role=server --tail=-1 --prefix
```

On Docker Compose, use `docker compose logs migrate cma-server`. Look before restarting the server. A check can also fail for another reason: the server shut down while it ran.